**`additionalDirectories` and `add_dirs` bring in skills**

`additionalDirectories` in the TypeScript Claude Agent SDK, and `add_dirs` in Python, extend where Agent Skills are found. For each directory `<dir>` you pass, the project setting source also covers `<dir>/.claude/skills/`. The reason is that the SDK hands those directories to Claude Code as `--add-dir`. If you set the setting sources explicitly, `'project'` must be included for these skills to be kept.